Message threads affect server-side fallback, the beta Claude Messages API feature that retries a refused request on another model. On a thread, the API might skip a fallback model. This matters even to developers who never chose threads explicitly, because the beta tool runner in Anthropic's SDK uses a thread by default. A model configured through the `fallbacks` field is therefore not certain to be tried when the request runs on a thread.